**Paying for seconds with money, capability or answers**

A team building on the Claude API may be willing to give something up for faster responses. The price can take three forms: dollars, model capability, or answers. The options that work this way are enabling fast mode, adjusting effort, picking a different model, switching thinking off, and capping how long the longest task may run. Because every one of them buys seconds at a cost, these latency levers are grouped under the name tradeoffs.